Deleting a channel in Slack also deletes that channel's Claude Tag data on Anthropic's side. Its sessions and transcripts go, including earlier sessions Claude had archived there. So do its channel memory and its scope (the channel's Claude Tag settings) with the routines and artifacts that belong to it. Workspace notes Claude saved from a public channel aren't tied to the channel. They stay until you delete them or disconnect the workspace, as does anything created under the workspace scope.